Curious whether she can borrow one of the new roles for her own debugging, a developer at a language school using a Claude-based essay-feedback product tries to assume it from her AWS account and is turned away.

Those roles trust only Anthropic callers. The Terraform setup file for an Enterprise Frontier Safeguards (EFS) customer-held Amazon S3 bucket on Claude Platform creates five roles for retained data: ingest, read, maintenance, media-erasure and verify. Each is named `anthropic-efs-<role_digest>-<role>`, where the digest is 20 characters specific to the bucket.

Assuming one requires all of these: a principal matching `anthropic-storage-broker-*` in Anthropic's AWS account, membership in Anthropic's AWS organization (`aws:PrincipalOrgID`), the matching `sts:ExternalId`, and an `sts:SourceIdentity` on that role's list, such as `anthropic-efs-ingest` for ingest. To read transcripts or review files, she needs grants in her own IAM policies.